A sales manager at a small logistics firm finds that what she knows about each customer is scattered across her inbox, chat threads and call recordings. She wants that material to end up as organized records without retyping it, and she wants an AI model to be able to draw on it.

Day AI, listed in the Claude marketplace on claude.com, describes itself as built for this. According to its listing, Day AI is an AI-Native CRM, meaning customer relationship management software, that transforms emails, chats and meetings into richly-structured CRM data. The listing adds that this data is stored in an LLM-optimized format, shaped for large language models, for "seamless and deep, relevant context retrieval." She can connect it through the listing's Add to Claude link.